**The wind-farm planner works, and now the running cost matters**

Months ago, an energy company's developer built a maintenance planner that juggles crews, weather windows and spare parts. She implemented it with Claude Opus 5.6, optimized the prompts for that model, and evaluated the plans until they met requirements. Usage is now growing, and her manager asks whether it can run leaner.

She has completed the first three steps of the capability-first approach, which starts on a highly capable model and pursues efficiency later. The next step comes as the workflow is refined, and it offers two things to try. One is a lower effort level, effort being the parameter on several Claude models that trades intelligence for speed and cost. The other is a more efficient Claude model.

Tuning effort often works better than switching models, and her existing evals show whether the plans hold up after either change.